# Four assumptions to remove from a Claude API client

Client code tends to bake in beliefs that do not hold on Claude Platform. These four are worth searching for.

**"Every model has the limits we wrote down."** Hard-coded numbers are unnecessary. For every available model, the Models API returns `max_input_tokens`, `max_tokens` and a `capabilities` object, so a program can discover limits and supported capabilities at runtime.

**"A feature that exists is usable everywhere."** Platform features work across the Claude Platform APIs, but each feature's page states where it can be used. Eligibility under zero data retention (ZDR) and HIPAA readiness is likewise given per feature. Fast mode illustrates a model condition: it yields up to 2.5 times more output tokens per second, only from supported models and at premium pricing. A client that turns it on for all traffic assumes both support and a budget.

**"No error means the request was answered."** Safety classifiers on some Claude models can decline a request. Such a classifier refusal comes back as a normal response, so a client has to examine what it received and cannot depend on an error path.

**"We must write our own retry loop for refusals."** Two built-in mechanisms exist, and they differ in where the retry happens:

| | Who retries | On what |
| :--- | :--- | :--- |
| Client-side fallback | Middleware in the Anthropic SDKs | The fallback models you list |
| Server-side fallback | The API, within the same call | A fallback model |

With server-side fallback the caller gets back one response for the call.